**We test the MCP tunnel stack on Docker Compose and run it on Helm. Where do the `mcp-proxy` settings live in each, and how does a CA bundle get into the container?**

For the Claude Enterprise MCP tunnel stack, both the location of the fields and the mount differ by deployment.

With Helm, fields such as `routes` and `log_level` are nested under `gateway.config` in `values.yaml`. To mount a CA bundle, the file that `upstream.tls.ca_file` points to for verifying `https://` routes, use `gateway.extraVolumes` together with `gateway.extraVolumeMounts`.

With Docker Compose, write the same fields in `config/mcp-proxy.yaml`. Supply the bundle as a bind mount on the `mcp-proxy` service, and make that mount read-only.